The method `client.organization.workspaces.rate_limits.update` in Anthropic's Python SDK accepts a mix of set and clear entries for one rate limit group. Its first argument, the rate limit ID, is positional; `workspace_id` and `limits` are passed by keyword. It calls Claude's Rate Limits API with Admin API credentials and isn't available on Claude Platform on AWS.

```python
client = anthropic.Anthropic()

entry = client.organization.workspaces.rate_limits.update(
    "rlt_01NwFawrTvAijwqn8AjKVBPS",
    workspace_id="wrkspc_01JwQvzr7rXLA5AGx3HKfFUJ",
    limits=[
        {"type": "requests_per_minute", "value": 2000},
        {"type": "input_tokens_per_minute", "value": None},
    ],
)
```

Here the first entry stores 2000 as the override, and `None` clears the input token override.